Race-day staff at a city marathon want to watch an agent's aid-station restocking plan appear as it is written. The developer's draft asks the server "anything new?" on a timer, using hand-written HTTP calls.

For real-time output, Claude Managed Agents has an event stream. `GET /v1/sessions/{id}/events/stream` is the primary way to receive what an agent produces during a session, the run that references the agent.

Reach it through the SDK in preference to hand-rolled HTTP. `sessions.events.stream()` delivers events live, and `sessions.events.list()` fetches the session's events, as `GET /v1/sessions/{id}/events` does.

Both calls belong in the design, because the stream has no replay. On every connect and reconnect, open the stream, fetch the list, dedupe by event ID and then proceed. Raw HTTP has a further trap: timeouts in Python's `requests` and `httpx` are per-chunk read timeouts and do not cap total time.